**Strange bug: my agent keeps reading a mangled style guide from a `read_only` memory store, yet the hosted version is intact. Self-hosted Claude Managed Agents worker. Why?**

Probably something modified the local working copy, for example a `bash` command, or a custom tool or MCP server served from the sandbox. Read-only access stops uploads, which explains the intact hosted file, but it doesn't stop local edits. The worker won't put the original back by itself, so later tool calls see the mangled text for as long as the worker serves that session. There is one exception: if the store gets a new version of that same file during that time, the worker's next sync overwrites the local file with it. Self-hosted sandboxes are in beta.